A trade journalist covering car retail needs an on-the-record comment from an executive explaining why a large industry supplier picked the AI it did. Anthropic's case study quotes Ben Flusberg, Chief Data Officer at Cox Automotive: "Claude consistently ranks among the most advanced generative AI models available, and continues to push innovation forward with each update." He also credited the choice of models within the Claude family: "The flexibility of having Sonnet and Haiku models easily available via API in Amazon Bedrock lets us optimize for latency, cost, and accuracy based on each specific use case." The specific versions named in the case study are Claude 3.5 Sonnet and Claude 3.5 Haiku. Both statements are Flusberg's assessment at the time of the case study.